Choosing a path, studying a lesson step by step, starting a project and preparing a question for the human teacher are the guided sessions named in the listing of AI School by MakeBox, a Claude marketplace plugin. The entry meant for these sessions is characterized there as a patient AI-school mentor. It is called school-mentor, the second of the plugin's two entries to carry that name.